A podcast platform wants to show creators a dollar figure before they click "analyze transcript." At present the button gives no hint, and a long episode surprises people on their invoice.

On the Claude API, the input side of that figure comes from token counting. The Python SDK's `client.messages.count_tokens()` returns `input_tokens`, and multiplying it by the model's per-token input price gives the estimate. For `claude-opus-5-6`, input costs $4 per 1M tokens, or 0.000004 dollars per token:

```python
count_response = client.messages.count_tokens(
    model="claude-opus-5-6",
    messages=messages,
    system=system
)

estimated_input_cost = count_response.input_tokens * 0.000004  # $4/1M tokens
print(f"Estimated input cost: ${estimated_input_cost:.4f}")
```

A count of 50,000 tokens works out to $0.20. The result covers input only, since `claude-opus-5-6` output is priced separately at $20.00 per 1M tokens. A different model needs its own input price as the multiplier.